**Where Claude works autonomously with tools that are already provided**

On Claude Platform, one product supplies a built-in toolset that Claude draws on by itself over the course of a session. If those tools don't cover a need, the product also lets you add custom tools, through a method specific to it. Developers looking for this session-based, autonomous tool use will find it in Claude Managed Agents.